A fund administrator oversees a mixed set of wallets, including Bitcoin and Tron addresses and some DeFi holdings. He wants to know what happens when a balance check hits something it cannot handle cleanly.

The tres-asset-balance-validation skill, part of the TRES Finance plugin for Claude Code, gives Claude a rule for three such cases:

- When an empty token list comes back for a non-empty wallet, flag the wallet as suspicious.
- When a wallet is non-EVM, such as Bitcoin, Tezos or Tron, skip it and list it under "Skipped wallets". Only EVM-compatible wallets are supported, which the skill attributes to a DeBank limitation.
- When a DeFi position's ID cannot be extracted, skip that position rather than crash.

His Bitcoin and Tron wallets therefore appear in the skipped list with a reason, not among the comparisons.